**An appended instruction becomes part of the history**

Tidying a Claude API conversation by removing an old operator instruction, or by polishing its wording, invalidates the thinking Claude produced after that instruction. This applies to models with preserved thinking, which include Claude Sonnet 5.6 and Claude Haiku 5.5. Because each instruction stays unchanged until the conversation ends, a new one is added only on an actual change. Both habits govern the mid-conversation `role: "system"` message, available on models that accept system messages.